Nicole Judson, Influencer Marketing Manager at Miro, recommended involving the people who will actually use a Claude Cowork workflow in its setup. She did this herself in two ways before going live: she recorded a Miro talktrack that walked her team through the project, and she had them test it with mock content. Judson told Anthropic, "Adoption happens when people see a tool solving a real problem from someone they trust."